"Not shown: the report can still hold credential values" is a title that a finding can carry in the `claude-security --tui` view of the Claude Security plugin. It indicates that the step that removes credentials did not complete. In that case the plugin's TUI.md says not to share the report files, and to remove each password, key and token from them first.